The Light connector, which joins Claude to the Light finance platform and is listed in the Claude marketplace, supports expense work. With the connection in place, a user can ask Claude to draft expenses and to submit them for reimbursement. Three of the connector's listed tools are named for this area: `get_draft_expenses`, `get_reimbursement_profile` and `get_reimbursement_status`.